# Decision guide: how should my code authenticate to the Claude API?

The right authentication method for the Claude API follows from where the code runs. Find your situation below.

**The code runs on your own computer.** Sign in with the CLI:

```bash
ant auth login
```

**The code runs in CI, or on a server that has an identity provider.** Use Workload Identity Federation.

**The code runs somewhere else.** Other methods cover the remaining cases. App Attest is an option for an iOS or macOS app, and a Developer API key is another method.

**The code reaches Claude through a cloud platform.** Claude is available both through the first-party Claude API and through cloud platforms. On a cloud platform, authenticate with the credentials that belong to that platform. Whether to take that route at all depends on infrastructure, feature availability, compliance requirements and pricing preferences.

## Where the credential goes

A direct HTTP request that calls Claude carries its credential as `Authorization: Bearer <token>`. The token can be an access token or a Developer API key. This header is required unless the request sets `x-api-key`.

The `x-api-key` header is an optional, legacy fallback for `Authorization`. It takes a Developer API key, and access tokens don't go in it. A request that authenticates with an access token therefore belongs on `Authorization`, while a request with a Developer API key can use either header.